An HR software vendor generates full employee handbooks with Claude. When a handbook gets cut off, its code copies the unfinished chapter into the conversation and adds a message saying "go on from here."

With Resumable Messages, a beta Claude API feature (header `resumption-2026-10-08`), that copying is unnecessary. A paused response returns finished blocks in `content`, unfinished output in `incomplete_content`, and a resumption token in `stop_details.resumption`. To continue, the vendor's code does the following:

1. It repeats the same request.
2. It adds an assistant message holding the complete blocks from `content`.
3. It puts the token in the `resumption` parameter.

Nothing from `incomplete_content` goes back, because the API replays incomplete blocks on its own when the turn resumes. When building a response from stream events, the code leaves out of `content` any block that closes with `incomplete: true`.